launch-your-agent, the Claude Code skill in Anthropic's GitHub repository anthropics/launch-your-agent, has a stated audience: a technical founder who is self-directed and working inside Claude Code. One of the key decisions recorded in the repository's CLAUDE.md follows that audience line. The skill is to show the machinery of building on Claude Managed Agents, meaning the curl and `ant` commands, and not hide it.